**Q: My cma-dispatcher container exits with an error right after it starts. Shouldn't it fall back to api.anthropic.com when my custom URL fails?**

No such fallback exists. Running `cma-dispatcher`, or equivalently `cma-dispatcher serve`, starts the loop that dispatches Claude Managed Agents work to Kubernetes sandbox pods. At startup it calls `work/stats` for the environment named in `ANTHROPIC_ENVIRONMENT_ID` at the address in `ANTHROPIC_BASE_URL`. Unless that call succeeds, the process exits non-zero, and it never retries against another host. Check that the base URL, the environment ID and `ANTHROPIC_ENVIRONMENT_KEY` are the values you intend. If you want Anthropic's API host, set `ANTHROPIC_BASE_URL` to `https://api.anthropic.com` explicitly, because the variable is required.